A hobbyist building a budgeting script asks Claude about the spending graphs in his bank's yearly summary PDF. The call succeeds, but he wants only the sentences of the answer to save in a notes file, and what he has is a response object.

In Anthropic's Python SDK, a Messages API response keeps its output in `response.content`, a list of blocks that each have a `type`. To get plain text, he keeps only the blocks whose type is `"text"` and joins their `text` values into one string. A small helper function wraps the request and the extraction together:

```python
from anthropic import Anthropic

client = Anthropic()

def get_completion(messages):
    response = client.messages.create(
        model="claude-sonnet-5-5", max_tokens=8192, messages=messages
    )
    return "".join(block.text for block in response.content if block.type == "text")
```

Calling `get_completion(messages)` now returns an ordinary string that he can print or write to his file.